Some plugins reference a remote MCP server that the same developer built or runs. Listing such a plugin in Anthropic's directory calls for two submissions, because the server is submitted separately and gets a connector listing of its own. In the developer portal on claude.ai, the plugin goes in under **Plugin bundle**, and a server not already submitted goes in under **MCP connector**, which takes one remote MCP server.